# A grant or RFP response in sequence, under the grant-rfp-writer skill

Anthropic's Small Business plugin contains the grant-rfp-writer skill, whose drafting reference lays out work on a response from first reading to submission.

**Before writing.** The compliance matrix is assembled as the checklist the submission is validated against. Into it go the deadlines for questions and for submission (with time zone) and the submission method; the evaluation criteria and their point values; all required forms, certifications and attachments; the required sections in the solicitation's own order; page limits overall and per section; and format constraints covering font, size, margins, line spacing, file type and file size.

**At the start of drafting.** The skill directs Claude to pull the closest earlier submission. The reference says this is not laziness: experienced bidders reach volume this way, and the wording has usually been through an evaluation already.

**While adapting.** Each reused paragraph is read against the present requirement. Pasted text tends to keep the wrong agency name, keep an outdated number, or respond to a requirement that is no longer the one asked.

**When something is missing.** A gap marker, a note requesting the absent number, reference or credential, goes into the draft. The reference prefers a gap the owner fills in five minutes to a made-up figure that carries into later proposals because it looked authoritative.

**After drafting.** The requirement is re-read and checked literally, because answering an adjacent question is the most common scoring failure the reference names.

**Before sending.** The pre-submission check greps for gap markers and blocks if any remain, since a placeholder must never ship. It also confirms that every matrix row is complete. The owner then approves the submission explicitly.